A recipe publisher's assistant computes nutrition tables for whole cookbooks in the background. Editors want to pick a chat up again next week, but after an exit nothing from the shutdown step can be found, and the API logs show no final request.

That matches the design of Anthropic's async tool loop tutorial for the Claude Messages API. When the loop stops, a cleanup step adds unsent final results to `messages` and ends each running call with a `failed` result. It sends no request, and the program then exits and discards `messages`. Those results matter only to an application that sends the conversation again later.

The publisher should save `messages` right after the calls are ended, even if the loop failed. In Python, with the tutorial's two functions:

```python
try:
    run_loop()
finally:
    end_running_calls()
    save_conversation(messages)  # the publisher's own storage function
```